# Aspect of Rigor in the k12-check-for-understanding Skill

The `k12-check-for-understanding` skill, published in Anthropic's GitHub repository anthropics/k12-teacher-skills, has Claude build a short formative check for a math standard. Its file `references/math.md` is the full instruction set for the build, Step 4 of SKILL.md, and it begins with the aspect of rigor, meaning the kind of mathematical demand a standard makes.

The standard's own verbs settle the rigor. *Understand*, *explain* and *represent* mark a conceptual standard. *Fluently*, *compute* and *solve* mark a procedural one, and *use … to solve real-world problems* marks application. A standard spanning two aspects is labeled Mixed, and Claude says which item covers which. The label goes in the meta block, and it drives item format, representation and what a good distractor (a wrong answer choice) looks like.

A check holds 1–3 items, since "one that discriminates beats three that don't." Conceptual items may be multiple choice, multiple select or constructed response, whichever reveals the understanding rather than the computation. Procedural checks rely mainly on constructed response and allow at most one multiple-choice item. Application items are constructed response, with the student's approach and reasoning visible.

Representation follows rigor as well. In a conceptual check for grades K–8, at least one item includes or describes a diagram, number line, area model or tape diagram, because an all-symbolic conceptual item measures procedure instead. In a procedural check, at least one item shows work as a student would, through a partially worked problem, a worked example with an error to find, or a show-your-work prompt. When the confirmed component of the standard names a representational form, that form is the one to use.